# Tool availability and tool permission in the Claude Agent SDK for Python

Two separate questions govern tool use in the Claude Agent SDK for Python. The first is availability: which tools Claude has. The second is permission: whether a call to a tool is approved. Different settings answer each question.

Availability starts wide. By default, Claude has the full Claude Code toolset, which includes Read, Write, Edit, Bash and others. The option for blocking specific tools is `disallowed_tools`.

Permission is the job of `allowed_tools`, an option of `ClaudeAgentOptions`. It is a permission allowlist, and a tool named in it is auto-approved. A tool missing from the list is not removed from Claude's toolset. It stays available, and the decision about it falls through to `permission_mode` and `can_use_tool`.

Consider this configuration:

```python
from claude_agent_sdk import ClaudeAgentOptions

options = ClaudeAgentOptions(
    allowed_tools=["Read", "Write", "Bash"],
    permission_mode='acceptEdits'
)
```

The list auto-approves three tools: Read, Write and Bash. The mode `'acceptEdits'` auto-accepts file edits. Edit does not appear in the list, yet Claude still has it, because `allowed_tools` never takes a tool away.

| Goal | Setting |
|---|---|
| Auto-approve a tool | Name it in `allowed_tools` |
| Decide on tools that are not in that list | `permission_mode` and `can_use_tool` |
| Block a specific tool | `disallowed_tools` |

A developer who wants to keep Claude from running Bash therefore uses `disallowed_tools`. Deleting `"Bash"` from `allowed_tools` only withdraws its automatic approval and hands the decision to the other two settings.